Long, multi-step checking rules are a project lead's main worry. His reviewers follow detailed directions for Japanese documents with unusual formats, and he doubts that a language model could keep to them all.

Nomura Research Institute (NRI) commented on this point in Anthropic's case study. Yuki Kitamura, promotion leader in NRI's AI Center of Excellence (AI-CoE), said: "What surprised us was how Claude could understand and follow complex instructions where other AI models had more trouble." The case study says this capability proved valuable for Japanese business documents with distinctive formats and specialized terminology. It also credits Claude's comprehension of Japanese language nuances for making it the optimal choice for NRI's document review system, where accurate understanding of context and business requirements is essential. The version that the case study names, for top performance in NRI's internal benchmarks, is Claude 3.5 Sonnet.